The environment service key in Claude Managed Agents (beta) is scoped to the work queue of one environment. That scope matters when a self-hosted sandbox runs untrusted code. Consider provisioning a separate workspace and environment for every trust boundary, so that each key reaches only that boundary's sessions, such as one user's, and not all sessions in a shared environment. On Claude Models on Google Cloud (Anthropic managed), separate workspaces don't limit the worker's reach, so use a separate project for each untrusted workload.